**HTTP 409 when creating a Claude API service account**

Two service accounts in one Claude API organization cannot share an identifier, so reusing an existing one makes the beta endpoint `POST /v1/organizations/service_accounts` respond with status 409. A valid identifier is a slug such as `ci-deploy-bot`: 1 to 255 characters drawn from lowercase letters, digits and hyphens. It goes in the `name` body parameter, which every request must include, while `description` and `organization_role` are both optional.